**Q: Where do srt's rules go, and what does it look like when one blocks something?**

Anthropic Sandbox Runtime (`srt`) takes its restrictions from `~/.srt-settings.json`. A `filesystem` object holds keys such as `denyRead`, `allowWrite` and `denyWrite`, and a `network` object holds `allowedDomains` and `deniedDomains`. The README gives this example for a sandboxed Model Context Protocol (MCP) server:

```json
{
  "filesystem": {
    "denyRead": [],
    "allowWrite": ["."],
    "denyWrite": ["~/sensitive-folder"]
  },
  "network": {
    "allowedDomains": [],
    "deniedDomains": []
  }
}
```

Under these settings, the server's attempt to write to the denied folder fails with an error:

```
✗ Error: EPERM: operation not permitted, open '/Users/ollie/sensitive-folder/test.txt'
```